**When to bring in the risk owner for a new Claude product**

A class of data that Claude could not touch before, a degree of autonomy it did not have, or people it was not previously in front of: any one of these counts as a new kind of reach for Claude. If a newly arrived product in a Claude Enterprise deployment creates such reach, the administrator should consult the organization's risk owner. The per-product question that surfaces this is "Does it move risk?".